**The Claude API is stateless, so surely a `cd` in one bash tool call is forgotten by the next?**

The API keeps nothing about your shell, but your application does, by sending every command to one long-lived bash process. Anthropic's Python example wraps that process in a `BashSession` class:

```python
class BashSession:
    def __init__(self):
        keys = ["ANTHROPIC_API_KEY", "ANTHROPIC_AUTH_TOKEN", "ANTHROPIC_IDENTITY_TOKEN"]
        unset = [arg for key in keys for arg in ("-u", key)]
        self.process = subprocess.Popen(
            ["/usr/bin/env", *unset, "/bin/bash"],
            stdin=subprocess.PIPE,
            stdout=subprocess.PIPE,
            stderr=subprocess.STDOUT,
            start_new_session=True,
            text=True,
        )

    def execute_command(self, command):
        sentinel = f"__CLAUDE_BASH_DONE_{uuid.uuid4().hex}__"
        self.process.stdin.write(f"{command}\necho {sentinel}\n")
        self.process.stdin.flush()
        output = []
        for line in self.process.stdout:
            if sentinel in line:
                break
            output.append(line)
        return "".join(output)


bash_session = BashSession()
print(bash_session.execute_command("cd /tmp && pwd"))
print(bash_session.execute_command("pwd"))  # still /tmp
```

The second call prints `/tmp` again. This persistence supports multistep work across tool calls, such as installing a package, creating a script and then running that script. Restarting the session clears the working directory and environment variables.